# Three events, three vocabularies: a lookup card for `updated_fields`

Anyone who filters Claude Tag events in the Activity Feed soon finds that searching for `model` or `allowed_hosts` misses the change. The feed labels changes with names of its own. The Claude Tag API is in beta for Claude Enterprise organizations only, and changes are recorded while the Compliance API is on.

In event names, an agent is a Slack channel or workspace, and a proxy profile is a Bundle. Read this card from the feed's name back to the thing that changed.

| Event | Name you see | What changed |
| --- | --- | --- |
| `ccr_agent_updated` | `slackbot_version` | `enabled` |
| | `system_prompt_addendum` | `instructions` |
| | `default_model` | `model` |
| | `default_environment_id` | `environment_id` |
| | `guest_policy` | `guest_policy` |
| | `self_sleep` and `wake_level`, together on every change | `reply_mode` |
| `ccr_agent_proxy_profile_updated` | `system_prompt_addendum` | Bundle instructions |
| | `github_installation_permissions` | Bundle repositories |
| | `plugin_ids` | Bundle plugins |
| `ccr_agent_proxy_credential_updated` | `display_name` | `display_name` |
| | `host_constraint` | `allowed_hosts` |
| | `auth` | `auth` |

Three cautions go with the card:

* `system_prompt_addendum` occurs in two events, so check the event before interpreting it. The Bundle event never includes the wording of the instructions.
* A credential's `path_prefixes` has no row. Editing only that field records `ccr_agent_proxy_rule_updated` and no credential event.
* `is_virtual` can sit next to the setting names in `ccr_agent_updated`, but it isn't a setting. It says that, before your API request, nobody had stored a setting or attached a Bundle there. Expect it for a channel that was set up without settings, and for a workspace where Claude was never used, unless connecting its Enterprise Grid set the workspace up.